**Create an agent, then use its ID**

A script that creates a Claude API agent (in beta) and retrieves it afterward has to carry the ID from one `ant` command to the next. It wants that single field and no quote characters around it:

```bash
AGENT_ID=$(ant beta:agents create --name "My Agent" \
  --model '{id: claude-opus-5-6}' --transform id --raw-output)
ant beta:agents retrieve --agent-id "$AGENT_ID"
```

Two global flags do the work. Selecting the field is the job of `--transform`, which takes a GJSON path, and unquoting the string is the job of `--raw-output`.